Two products share Fatima's MCP (Model Context Protocol) client code: a dashboard that users run on their own machines and open at `localhost`, and a hosted version served from her company's domain. Both run in a browser, so she labels both as web apps when they register automatically.

During Dynamic Client Registration, which obtains OAuth client IDs without user interaction, the MCP specification assigns `application_type` differently:

- Native applications SHOULD use `application_type: "native"`. These are desktop applications, mobile apps, CLI tools and locally-hosted web applications accessed via `localhost`.
- Web applications SHOULD use `application_type: "web"`. These are remote browser-based applications served from a non-local host.

Fatima's local dashboard counts as native even though it opens in a browser, and only the hosted version is `"web"`. Dynamic Client Registration is deprecated as of protocol version `2026-07-28`; new implementations should use Client ID Metadata Documents.